**Comparison: Options, Personalization and Copies in Create Listing for Etsy**

Create Listing for Etsy, a Claude marketplace plugin, does more than create new Etsy listings. It also adds sizes, colours and personalization, copies a seller's own listing, and writes text for a Printify product. Three of its skills are closely related, because two of them set up parts of a listing and the third reuses those parts.

| Skill | What it produces | Pricing | When it is used |
|---|---|---|---|
| add-options-and-sizes | Options such as size, colour or style | A price and stock for each combination | The seller wants variations, sizes, colours or different prices in one listing |
| add-personalization | Fields such as a name to engrave, a choice list or a photo upload, with clear instructions | An optional extra price | The seller sells custom or personalized items |
| copy-a-listing | A new listing with new text, made from one the seller already has | Not covered in its description | The seller wants to duplicate or clone a listing for a similar product |

The first two skills treat price differently. With add-options-and-sizes, every combination of options has its own price and its own stock. With add-personalization, an extra charge is a choice that the seller can skip.

The copy-a-listing skill builds on both kinds of setup. When it makes a listing for a similar product, it reuses the facts, photos, options and personalization of the earlier listing. The text is the part that it writes fresh.